`extend/_template` is the starting directory for a new breakout (an agent scenario that attendees run and improve) in Anthropic's agent-sdk-workshop repository. Copying it is the first step of the process:

```bash
cp -r extend/_template 02-breakouts/my-agent
```

The copy contains `config.py`, `run.py` and `README.md`, which are the three files that every breakout needs. It also includes a `data/` directory, which is empty at this point.